Kaveh Bello, a product manager, has added the august connector to Claude but has never created an account area with the service. He wonders whether he must leave Claude to get started.

According to the august listing, he does not need an existing workspace. He can simply ask Claude:

```
set me up on august
```

Claude then creates a workspace on the spot. Kaveh's part is short: he names it and picks his vertical, meaning his line of business. The workspace is only the first step, because august's digital twins, its models of a company's individual users, are built from that company's own user data. So from there Kaveh connects his data and lets august build the twins from it. The listing puts these steps under the heading "Getting your twins ready."